**Q: How do I keep the Claude advisor tool from calling Opus too often, and how do I see what it's costing me?**

Anthropic's advisor tool, released in beta on April 9, 2026, lets an executor model such as Sonnet or Haiku consult an advisor model such as Opus, and it has two built-in cost controls. The first is the `max_uses` parameter, which caps advisor calls per request. Anthropic's example sets it to 3:

```python
{
    "type": "advisor_20260301",
    "name": "advisor",
    "model": "claude-opus-4-6",
    "max_uses": 3,
}
```

The second is reporting: advisor tokens appear separately in the usage block. That separation lets developers track spend per tier, distinguishing what the advisor consumed from what the executor consumed.